Not everything carries over when someone moves from individual use of Claude into a Team or Enterprise organization, which is worth weighing before shutting anything down. A new member who had already signed up with their work email faces a choice after joining. They may hold on to both accounts, unless the organization has claimed their account, or they may close the personal account.